`files-api-2025-04-14` is an identifier associated with the Claude Files API, the feature for uploading files, downloading them and referencing them in messages. Code written against `files-api-2025-04-14` has a documented path forward: Anthropic publishes migration steps for it on the Files API page of the Claude Platform docs, at `https://platform.claude.com/docs/en/build-with-claude/files.md`.